**Decision Guide: Picking a Starting Skill in Ahrefs Skills - Automations.app**

The Ahrefs Skills - Automations.app plugin appears in the Claude marketplace on claude.com with twelve Agent Skills, all read-only. Together they cover Ahrefs SEO research, Site Explorer, Keywords Explorer, Site Audit, Rank Tracker, backlink analysis, content gaps, and reporting. The questions below point to three of those skills.

**Is the open question how to use the Ahrefs API?**
Choose `ahrefs-api-readiness`. This is a planning skill for read-only Ahrefs API use. The plan takes in four matters: permissions, endpoint entitlements, usage units and licensing.

**Is the open question which search terms to target?**
Choose `ahrefs-keyword-research`. It finds Ahrefs keyword clusters, which are groups of related search terms. Five criteria shape the clusters: intent, country, volume, Traffic Potential, and SERP fit. SERP stands for search engine results page. A request that concerns search terms in one particular country fits this skill, since country is among its criteria.

**Is the open question who links to a site, and how good those links are?**
Choose `ahrefs-backlink-audit`. Backlinks are links arriving from other sites, and referring domains are the sites that send them. The skill audits both in Ahrefs, looking at relevance, recent changes, and source quality. A question about what has shifted lately in a site's inbound links belongs here, because recent changes are part of the audit.

**Quick match**
- Permissions, entitlements, usage units or licensing: `ahrefs-api-readiness`
- Keyword clusters: `ahrefs-keyword-research`
- Backlinks and referring domains: `ahrefs-backlink-audit`